**Q: How big can a page or file be when Claude Code publishes it with the Artifact tool? I have 23 MiB in my notes, and my file is about 28 MiB.**

Your notes hold the old figure. Claude Code 2.1.352 (December 17, 2026) changed the Artifact tool to publish pages and files of up to 32 MiB, up from 23 MiB. The higher limit covers both pages and files.

A 28 MiB file was over the earlier 23 MiB limit but is within 32 MiB, so it fits the size limit from 2.1.352. Anything larger than 32 MiB is still beyond it. You can confirm which version you have installed by running `claude --version`.